A retired luthier and his programmer daughter are making an assistant for guitar repair shops. He wants to dictate everything he knows, and she wonders whether Claude could write the instructions without him.

Iterative development of an Agent Skill, instructions in a `SKILL.md` file that Claude loads when relevant, gives each contributor a distinct part. Claude A, the instance that helps design and refine the Skill, identifies what an agent needs. The people building the Skill provide domain expertise, here the luthier's knowledge of necks and frets. Claude B, a fresh instance with the Skill loaded, reveals gaps through real usage.

In practice, father and daughter draft the Skill with Claude A, give Claude B real repair questions, and carry its misses back to Claude A. Each refinement then rests on observed behavior rather than on assumptions about what a shop will ask.